Pacific Community Ventures (PCV) used Claude to synthesize anonymized worker feedback for small business owners, according to the Claude case study about the lender. Responses from PCV's worker surveys, with names stripped out, were packaged into feedback loops meant to strengthen retention and job satisfaction. The case study describes this practice as often out of reach for small business owners.